**Q: We've been running Claude Code Action for a while on the older 0.x releases. Is there an official write-up on upgrading, and should I expect everything to break?**

Yes, there is one. The anthropics/claude-code-action GitHub repository has a migration guide at `docs/migration-guide.md` that covers moving from v0.x to v1.0. Claude Code Action is the GitHub action that lets Claude Code answer questions and implement code changes on PRs and issues.

According to the guide, v1.0 introduces intelligent mode detection and simplified configuration while keeping backward compatibility for most use cases. "Most" is the guide's word, and it also lists breaking changes: a set of deprecated inputs, such as `mode` and `direct_prompt`, each paired with its replacement.